**Would one threaded request change ZDR for everything else?**

*A colleague told me that calling a Claude feature outside zero data retention knocks out ZDR across the whole organization. Is that how message threads behave?*

It isn't. Two separate statements hold. Message threads, meaning `/v1/messages` requests with the `thread` parameter, are not eligible for zero data retention (ZDR). Using them, however, does not affect your organization's use of other ZDR eligible features. The beta feature (header `message-threads-2026-08-12`) works by keeping the conversation, system prompt and tools on the server between turns. Those contents are held in memory, encrypted under a server-managed key, never written to durable storage, and deleted no more than 1 hour after the thread's last use. Even with that handling, the status for threads remains not eligible.